**How to send Claude Agent SDK telemetry to your observability stack**

OpenTelemetry (OTel) is native to the Claude Agent SDK because the SDK shares the Claude Code runtime, which exports OTel metrics and events once export is enabled. Turning it on is optional, and your agent runs identically with telemetry on or off.

**1. Set the environment variables.** Replace `your-collector` with the host of your collector.

```bash
export CLAUDE_CODE_ENABLE_TELEMETRY=1
export OTEL_METRICS_EXPORTER=otlp
export OTEL_LOGS_EXPORTER=otlp
export OTEL_EXPORTER_OTLP_PROTOCOL=grpc
export OTEL_EXPORTER_OTLP_ENDPOINT=http://your-collector:4317
```

**2. Point the export at a stack you already run.** Grafana, Datadog, Honeycomb and Langfuse are all suitable destinations.

**3. Correlate activity by prompt.** With telemetry enabled, every tool call and every API request emits an event tagged with a `prompt.id`. When an expense agent calls its policy tool and makes several API requests for one submission, that tag links all of those events back to the prompt that started them.

**4. Read per-run figures in code when that is all you need.** You do not need a collector to learn what a single run cost. `ResultMessage`, the event that ends each response, carries `.total_cost_usd` and `.usage`, covering input and output tokens, cache reads, cache writes and turn count. In Python, with `expense_options` as your `ClaudeAgentOptions`:

```python
from claude_agent_sdk import ClaudeSDKClient

async with ClaudeSDKClient(options=expense_options) as client:
    await client.query("Coffee, $6")
    messages = [m async for m in client.receive_response()]

print(messages[-1].total_cost_usd)
print(messages[-1].usage)
```